**Q: A tool in the Managed Agents TypeScript MCP server answered "not available through this server". So the agent definitely exists and is just blocked, correct?**

You can't conclude that. In the server from anthropics/claude-quickstarts (`managed-agents/mcp-server-typescript`), that message means the agent is not in `ALLOWED_AGENT_IDS`, the allowlist of agents the server may reach. For a tool that takes a `session_id`, it means the session's agent is not on the list. The wording is the same if the ID doesn't exist at all, so the refusal tells you nothing about whether the agent or session is real.

Check both possibilities: confirm that the ID is right, and confirm that the agent appears in `ALLOWED_AGENT_IDS`.